**On an html-plan page, where does my own wording end up? And what's the top heading for?**

Your own words appear under "Why", which belongs to the Title. The html-plan community plugin produces a plan as one HTML page arranged as a tree of claims, and the Title is the top of that tree. It answers the question "What is this?" and is shown as a short name, with the "Why" text in your words beneath that label.

The Title therefore gives a reader two things: a brief name for the work and your phrasing attached to it. Mockups, call stacks and code belong to the three numbered levels below the Title.